Over several months, a community garden coordinator called Hana has built up a set of artifacts in Claude, among them a planting calendar and a volunteer rota. She would like them gathered in one place that is recognisably hers, under a name of her own choosing.

A Claude profile does this. The profile is a page belonging to the user, and it comes with a username: Hana picks a unique @name, then shares her artifacts on her own profile page. Because the @name is unique, it identifies her profile and no one else's. Claude profiles and usernames are in beta on Max and Ultra plans, so Hana needs one of those two plans. To begin, she selects her name or initials at the bottom left of claude.ai and then selects Create Claude profile.